**Checklist: the public boundary of the Anthropic C# SDK**

A public member of the Anthropic C# SDK makes promises about its signature, its errors and the resources it returns. The items below reflect CLAUDE.md, the contributor guide of anthropics/anthropic-sdk-csharp.

**Visibility**
- [ ] The type is `internal` unless it is deliberately public. `Anthropic`, `Anthropic.Bedrock` and `Anthropic.Mcp` grant the test project `InternalsVisibleTo`.
- [ ] The type is `sealed` unless it was designed for inheritance.
- [ ] Any change to an existing public signature is treated as breaking, whether or not `detect-breaking-changes` can see it. Adding an overload usually does not break anything.

**Errors**
- [ ] Reference arguments at public entry points are guarded with `ArgumentNullException`.
- [ ] Beyond that boundary, values declared non-nullable do not need a second check.
- [ ] Runtime data that proves absent or malformed, such as an API payload, raw JSON or a URI segment, produces a descriptive `AnthropicInvalidDataException` instead of a null reference exception.
- [ ] A keyed lookup comes in two forms. `TryGetX` returns `null` or `false`, and `GetX` goes through the `Try` variant and throws `KeyNotFoundException`.

**Resources and I/O**
- [ ] Nothing the returned object still depends on is disposed or placed in a `using`, whether it is a `CancellationTokenSource`, a stream or an `HttpResponseMessage`.
- [ ] Reads allow for receiving fewer bytes than were requested.
- [ ] Reads remain async and accept the caller's `CancellationToken`.
- [ ] Each library `await` uses `.ConfigureAwait(false)`.
- [ ] No new console output appears, since the only output is the existing user-facing warnings written to `Console.Error`.